**Deleted groups appear, default settings do not**

An admin reviewing Claude Code managed settings in a Claude Enterprise organization might see an entry for an RBAC Group that no longer exists, and might look in vain for an entry covering the default settings. Both results are expected. Deleted groups are kept in the results while settings remain attached to them, and the defaults are excluded. These are the rules of List RBAC Group Claude Code Managed Settings, the beta endpoint `GET /v1/organizations/claude_code/managed_settings/rbac_groups` in the Claude Code Managed Settings API.